**Turn-scoped system message as a progress reminder on Claude Platform**

A turn-scoped system message can serve as a reminder that asks a Claude agent for a progress update. The technique has two parts. First, the developer's code counts silent tool-calling steps, meaning steps in which the agent calls tools without giving an update. Second, the code sends a turn-scoped system message asking Claude to provide one. Anthropic demonstrates the technique in the Claude Platform thinking example "Reminding a quiet agent to send progress updates."